**Q: My analysts love cramming several questions into one prompt. How did Claude Fable 5 handle that kind of thing when Hebbia tried it?**

It handled them well in Hebbia's testing, as reported in July 2026. Hebbia, which builds AI diligence software for finance, has a test that runs through its agent system with the tools its chat product uses, on open-ended, multi-source analysis. In that run, Claude Fable 5 kept every part of a multi-part request in hand at the same time, answered all of the parts, and cited each answer back to its source. Hebbia found that Claude Fable 5 tracked complex queries that prior models kept dropping.